The Dext connector is a read-only connector listed on the Claude marketplace for accounting and bookkeeping firms. With it, a user can put questions to Claude about client data health, VAT and Corporation Tax (CT) positions, aged debt, workflow and team capacity. A question can concern a single client or span the firm's entire portfolio of clients.